**Why Claude Code must sign in again after an organization signs a member out**

Apps such as Claude Code have to sign in again when the OAuth tokens issued to a member for an organization are ended. One Claude API beta call ends those tokens in addition to the member's sign-in sessions. The tokens it ends are the ones issued to the member for the organization in question. That call is Sign Out User, sent as:

```
POST /v1/organizations/users/{user_id}/sign_out
```